Before loading any data, a database engineer named Olu wants to design a table with one row per document in his organization's Claude projects. He has been guessing at columns and would like to know what he can actually fill in.

The Claude API compliance endpoint `GET /v1/compliance/apps/projects/documents/{document_id}/metadata` returns eight fields: `id`, `claude_project_id`, `created_at`, `filename`, `md5`, `mime_type`, `size_bytes` and `user`. A 200 response has this shape:

```json
{
  "id": "id",
  "claude_project_id": "claude_project_id",
  "created_at": "2019-12-27T18:11:19.117Z",
  "filename": "filename",
  "md5": "md5",
  "mime_type": "text/plain",
  "size_bytes": 0,
  "user": {
    "id": "user_01WxYzAbCdEfGhJkMnPqRsTu",
    "email_address": "jane.doe@example.com"
  }
}
```

Olu should make the columns drawn from `user` nullable, because that field can be null. He needs no column for the document text from this call, since the response excludes the content body.